With both an API key and an auth token available, the Anthropic CLI (`ant`) authenticates Claude API requests with the key, because it checks keys first and stops at the first match. From version 2.17.0, adding the `--profile` flag makes the request disregard the two exported variables. Each credential has a variable and a flag: the key uses `ANTHROPIC_API_KEY` or `--api-key-stdin`, and the token uses `ANTHROPIC_AUTH_TOKEN` or `--auth-token-stdin`.